Update a Credential on Google Cloud (Anthropic managed) changes a vault credential's `display_name` and `metadata` through `claude.googleapis.com`. This beta endpoint takes the project and workspace ID in the URL, and the curl request below authenticates with a Google access token from application default credentials. The `metadata` value works as a patch, so omitted keys stay as they were.

```bash
curl https://claude.googleapis.com/v1/projects/$ANTHROPIC_GOOGLE_CLOUD_PROJECT/locations/global/workspaces/$ANTHROPIC_GOOGLE_CLOUD_WORKSPACE_ID/invoke/v1/vaults/$VAULT_ID/credentials/$CREDENTIAL_ID \
    -H 'Content-Type: application/json' \
    -H 'anthropic-version: 2026-10-21' \
    -H 'anthropic-beta: managed-agents-2026-04-01' \
    -H "Authorization: Bearer $(gcloud auth application-default print-access-token)" \
    -d '{
          "display_name": "Example credential",
          "metadata": {
            "environment": "production"
          }
        }'
```